Asking a local Claude Code session to plan a task, or giving it a subtask, is possible from a phone or browser over Remote Control under two conditions: the version is Claude Code v2.1.345 or newer, and feature-flag fetching is turned on. Write the task inline with the command, as in `/plan fix the auth bug`; `/subtask` takes its task the same way.